**Which Claude Tag feature teaches Claude what**

To let Claude see a team's tools and the information available in them, the Claude Tag feature to use is connections. Getting Claude to reflect how the team thinks is done with corrections, which are kept in memory and channel instructions. The question of when Claude should act on its own initiative belongs to untagged replies, and the question of when it should begin work that nobody requested belongs to routines.